A decline of about 45% in user-flagged content issues followed a series of upgrades to newer Claude models: reports went from 33 per 10,000 questions in early releases to roughly 18. Matt Todd, a Senior Engineer, regards the figure as a "good keystone indicator" that each new model improves the user experience. The numbers belong to Notability Learn, the study tool that Notability builds from students' own notes.